A librarian maintains a reusable cataloging workflow made of instructions plus three reference files. She wants to revise only the instructions and is about to upload a zip containing the new instructions and one reference file, assuming the other two will stay put.

They won't. In Claude Desktop for Claude for Government, this workflow is a skill, and a `.skill` or `.zip` file holding several files replaces the whole skill, deleting any file it leaves out. Her zip would remove two references. Uploading only the new `SKILL.md`, the skill's instructions file, leaves the other files as they are. The same holds if she has Claude rewrite the instructions in Chat and saves that version.